Step 7 of `rfq-to-quote`, a skill in the Claude for Manufacturing plugin, is the design step, and it has four paths. Path C2 works from a drawing and path A from text specs; both build an estimating model in a new document using create-from-scratch calls. Path B adapts a prior part's model by opening it, applying parameters and saving it as new, following `adapt-prior-model.md`. Path C1 imports a customer's STEP file and is marked unverified.